**Zoom RTMS streams everything over a single WebSocket, right?**

No. According to the zoom-rtms skill in the Zoom plugin of the anthropics/knowledge-work-plugins repository, Zoom Realtime Media Streams (RTMS) has a two-phase WebSocket architecture with two separate connections. The Signaling connection handles authentication, control and heartbeats, while the Media connection carries the actual audio, video and transcript data.

The skill writes the lifecycle as Webhook -> Signaling -> Media -> Streaming. A webhook event arrives at your backend first, the Signaling phase follows, the Media phase comes after that, and then streaming begins. The skill documents the two-phase design in `concepts/connection-architecture.md` and the flow in `concepts/lifecycle-flow.md`.